**Where do I control how finely Claude's citations slice up my source material?**

Your choice of document type decides it. Citations in the Claude API, which return the passages that support each claim in a response, work with three document types and no others. Plain text suits simple prose: the API chunks it into sentences, and citations give character indices counted from 0. PDF suits PDF files that contain text: the text is also chunked by sentence, and citations give page numbers counted from 1. Custom content suits lists, transcripts, special formatting and more granular citations: the API adds no chunking, and citations give block indices counted from 0. A chunk is the smallest unit Claude can cite, so custom content gives you direct control. All active Claude models support citations.